**My input line turned into "Allow tool call?" while connected to a session. What do the options do?**

That prompt means the Managed Agents session has a tool call waiting for approval. This happens under `always_ask`, or under `auto` when no determination was made. `ant beta:sessions connect`, the `ant` CLI command that attaches your terminal to a session, then offers three choices: **Yes**, **No**, and **No, and tell the agent why**.

Your answer goes out as a `user.tool_confirmation` event, which the CLI sends for you. The third choice lets you type a reason, and that text travels as `deny_message`. For example, you could refuse a call and type "work on the staging branch instead", so the agent receives a direction along with the denial.